**Q: Where do `ClearAt` and `OutputConfig` get set now? Asking for both Go and C#, latest Claude SDK majors.**

Set them on `BetaSystemMessageParam`, the beta type for system-role messages. That holds for the Go SDK v2 and the C# `Anthropic` package v13, both of which send API version `2026-10-21`.

In Go, the two fields moved there from `BetaMessageParam`, which is now a union with one type per role. In C#, `BetaSystemMessageParam` is the only class that has them, so the beta user and assistant classes do not.

Go needs one more edit. The `BetaMessageParamClearAt` type and its constants were renamed, and their names now start with `BetaSystemMessageParamClearAt`.